If a request from a Slack channel matches nothing in that channel's Claude Tag Bundles, including any applied by a multi-channel claude.ai rule, Agent Proxy moves outward to the workspace. From there it tries Slack defaults (every workspace) and finally wider Bundles like the organization's. Whichever level first holds a matching domain entry or Bundle credential settles the outcome. Hidden priorities on read-only entries, credentials supplied from wider levels and channel-only access can alter this. The sequence, valid in Anthropic-hosted environments, is the order of precedence. Its entries are managed through the Claude Enterprise-only beta Claude Tag API.